**I remember Anthropic announcing a goal feature for Claude Code in its changelog, and I think it was filed as a command-line feature. Am I remembering that correctly?**

Your memory is right. The Claude changelog entry that announced the new `/goal` command was titled "Set a goal and Claude Code keeps working until it is met". It listed the feature's surface as the CLI, the command-line interface, and its department as Engineering. The entry described `/goal` as a command that takes a completion condition and keeps Claude looping across turns until that condition is true.